A platform lead named Grace wants to know how an agent run's spend splits between models. Her team had begun building the split by hand, tallying tokens message by message and applying prices from a spreadsheet.

The Claude Agent SDK already provides a per-model cost breakdown on the result message, the message that ends the agent loop. The field name depends on the language: `modelUsage` in TypeScript and `model_usage` in Python.

```typescript
// TypeScript: message is an SDKResultMessage
console.log(message.modelUsage);
```

```python
# Python: message is a ResultMessage
print(message.model_usage)
```

The same result message holds the cumulative estimate, `total_cost_usd`, so Grace can read the split and the total in one place. The SDK's cost figures are client-side estimates that can drift from actual billing, so they suit her comparison but not end-user charges.